Several product squads send their pull requests to Nadia's design-system team with the same question: "Is this on-system?" The queue grows, squads wait, and those who skip the queue apply their own reading of the rules.

Nadia has already built a custom skill in Claude Cowork called `/drift-review`, saved from a review in which Claude flagged where screens and PRs departed from the design system. The skill carries her team's tokens, component map, severity scale and exception list. A skill like this can be shared with teammates, so she shares it with the squads. Every squad then gets the same review on every PR, judged against the same standards, and the design-system team stops being the bottleneck for deciding whether a change follows the system.